**For a one-line alert title on attestation updates, is the `type` field enough, or should I pull in other fields?**

The `type` alone is too coarse, since `org_security_control_attestation_updated` only tells you that some attestation changed. In the Compliance API Activity Feed, three fields carry the detail:

- `control` names the security control, which is one recommended setting or practice.
- `action` reports what happened to that control's attestation, meaning a person's recorded statement about the control.
- `status` holds the value of the attestation.

An activity with `"control": "directory_sync_enabled"`, `"action": "attested"` and `"status": "accepted_risk"` gives you the subject, the event and the value. A title built from all three tells an analyst which control is involved, what happened and what was stated.